Refreshing credentials for Claude Platform on AWS from inside Claude Code got its own entry in release 2.1.186, dated June 22, 2026. The condition for the entry to appear is that `awsAuthRefresh` has been configured. With that in place, typing `/login` presents an option labeled "Claude Platform on AWS - refresh credentials".